**Q: When I compact a Claude conversation, a one-line paraphrase of what the user first asked for should be enough, right?**

The summary format in the Claude Cookbook recipe "Session memory compaction" asks for more than that. Its session memory prompt, which has Claude condense a long chat into a structured summary, opens with a User Intent heading. That heading records the user's original request together with any refinements, and key requirements go in as direct quotes. Goals can also shift mid-conversation, so the prompt asks for that progression to be captured. The exact wording is:

```
## User Intent
The user's original request and any refinements. Use direct quotes for key requirements.
If the user's goal evolved during the conversation, capture that progression.
```